**Matching a cost goal to a Claude control**

Start with the goal. If the bill must fall while quality holds, turn on prompt caching. If some intelligence can be spared for quicker, cheaper work from the model already in use, lower the effort level. If another member of the Claude family might fit better on capability, speed and cost, the task is model choice. If a Claude Managed Agents session must not spend past a dollar amount, give it a session budget.